**A 404 seconds after the last reply**

A 3D-printing assistant starts a slicing job and tells Claude right away that the tool is still working, with the outcome to follow. The server-held conversation was used moments ago, yet that progress report comes back as a 404.

Two Claude API features meet here. Async tools report an unfinished call through a `tool_result` block with `status: "running"`. Message threads (Messages API beta, header `message-threads-2026-08-12`) let a continue request carry only new messages. Threads don't support async tools in some cases: a continue request that sends the `running` block, or a later block for that same call, can return a 404 error.

Handle a 404 on those turns. For `thread_not_found`, replay the full conversation with `system` and `tools` in a new request using `"thread": {"type": "create"}`. Sending the full conversation without `thread` avoids the combination altogether.